A QA lead writes `mode: "strict"` in the configuration for his team's Claude Code plugin, while a teammate writes `mode: strict`. YAML treats the two as equivalent, but a plain text extraction keeps the quotation marks, so the values come out different.

The plugin-settings skill in Anthropic's plugin-dev toolkit deals with this in its complete parsing example. The string field `mode` passes through one extra `sed` step that strips surrounding double quotes. `FRONTMATTER` holds the YAML block from the top of the settings file:

```bash
ENABLED=$(echo "$FRONTMATTER" | grep '^enabled:' | sed 's/enabled: *//')
MODE=$(echo "$FRONTMATTER" | grep '^mode:' | sed 's/mode: *//' | sed 's/^"\(.*\)"$/\1/')
MAX_SIZE=$(echo "$FRONTMATTER" | grep '^max_size:' | sed 's/max_size: *//')
```

Only `mode` gets that step. The boolean `enabled` and the numeric `max_size` are extracted without quote stripping, so any quotes around those two values stay in the variables.